**Seeing which tool the router picked, and why**

Three log lines accompanied each test query in the Claude Cookbook's Python notebook on LlamaIndex's `RouterQueryEngine` with Claude, published March 1, 2024. First came a POST request to `https://api.anthropic.com/v1/messages`, then "Selecting query engine" with the engine's number and the reason, then a second POST to the same URL. This output shows up because the notebook clears the root logger's existing handlers, attaches a `StreamHandler` on `sys.stdout`, and sets both logger and handler to `logging.INFO`:

```python
import logging
import sys

logger = logging.getLogger()
logger.setLevel(logging.INFO)
logger.handlers = []

handler = logging.StreamHandler(sys.stdout)
handler.setLevel(logging.INFO)
logger.addHandler(handler)
```